When a single engineer wants several streams of work moving at once, the engineer can start more than one complete instance of Claude Code and hand each instance a different task. Each instance gets a Git worktree to itself and holds its own conversation in its own context window. An additional Claude Code instance set up this way is called a parallel session.